Deciding whether to allow a Claude Code or Cowork feature, bypass permissions mode being one example, is up to the Claude Enterprise organization itself, even with the HIPAA configuration applied. Anthropic's coverage marking answers a narrower question, namely whether the organization's Business Associate Agreement (BAA) applies to the feature. A feature for which the answer is yes is marked "Covered," and the word carries no meaning beyond that.